# Decision Guide: After the Hill-Climb Loop Stops

An eval hill-climb improves a Claude-powered app by alternating eval runs with code changes. Once the rounds end, four decisions remain.

**Merge or not?** Look at the delta on the held-out test cases, baseline against winner. Overlapping confidence intervals, or a paired test over cases that fails to reach significance, put the delta within noise of zero. The recommendation is then not to merge, stated plainly. An honest null result with next ideas is worth more to the user than an inflated small gain.

**What is left to try?** List the remaining levers without waiting to be asked, and make them concrete. Examples: `effort=medium` looked promising on latency but the prompt was not re-tuned for it; the `summarize` tool description is still vague; the judge, the model that grades outputs, could move to `claude-sonnet-5-6`. Add any idea that seemed to need a larger change than the target allowed.

**Which workflow comes next?** This applies when the climb's goal was neither cost nor latency and one of them still matters.

| Remaining concern | Workflow | Starting point |
|---|---|---|
| Cost | `/claude-api cost-optimize` | where the money goes |
| Latency | `/claude-api latency-optimize` | where the time goes |

Neither begins from the eval's failures. Both use the existing eval to confirm that quality holds.

**Keep the eval?** If the eval and flow directory are not yet committed, choose among committing the eval, committing it with transcripts, or leaving it out. The first is recommended. The harness change in the pull request is half the value, and the other half is measuring a fresh baseline on the next model with no rebuild.